**Q: Which fields of the QuickBooks P&L response are safe to read?**

Anthropic's Small Business plugin answers this in its QuickBooks report traps file. From the top-level summary of the profit-and-loss response, skills may read only `netIncome` and `totalIncome`. Three other summary fields, `totalExpenses`, `grossProfit` and `grossProfitMargin`, are to be treated as unset, since the summary reports expenses as zero and a margin of 100 in disagreement with the rows.

Income, expenses and COGS (cost of goods sold) should come from the report rows or from `monthlyBreakdown`, which the file says is also correct. A gross margin, for instance, gets worked out from those figures, not lifted from the summary.